**Status and wait commands in QuickDesign's `ad-creator` group**

The `ad-creator` (Smart Ad Creator) group of the QuickDesign CLI has four commands for following jobs. `status <requestId>` makes a one-shot check on a single ad job, and `wait <requestId>` resumes polling on it. `batch-status <batchId>` checks an Advantage+ batch (the 16-concept fan-out) once. `batch-wait <batchId>` resumes polling on such a batch and downloads every completed concept to the directory given with `-o`.

```
status <requestId>
wait <requestId> [--timeout] [-o path]
batch-status <batchId>
batch-wait <batchId> [--timeout] [-o dir]
```